`sq.gr.co_occurrence` is the squidpy (`sq`) function that the scvi-tools skill uses to study spatial cell type interactions after DestVI deconvolution. In the skill's spatial transcriptomics reference, in the Bio-Research plugin of anthropics/knowledge-work-plugins, a neighbor graph is built first with `sq.gr.spatial_neighbors`. Co-occurrence then runs with `cluster_key='dominant_type'`, the `obs` column naming the cell type with the highest DestVI proportion at each spot, and `sq.pl.co_occurrence` plots the result.

```python
sq.gr.spatial_neighbors(adata_spatial)

sq.gr.co_occurrence(adata_spatial, cluster_key='dominant_type')
sq.pl.co_occurrence(adata_spatial, cluster_key='dominant_type')
```